**Q: Shortest path from an empty Python file to a Claude API client object?**

One install and two lines. In the terminal:

```bash
pip install anthropic
```

Then in the file:

```python
import anthropic

client = anthropic.Anthropic()
```

The empty parentheses are deliberate. With no arguments, the Anthropic Python SDK's constructor resolves credentials from the environment: the `ANTHROPIC_API_KEY` variable, the `ANTHROPIC_AUTH_TOKEN` variable, or a profile created with `ant auth login`. One of those needs to be in place for the client to find credentials. This form is the preferred one for local development, and a key should not be hardcoded into the script. The `api_key` argument exists only for cases where a specific key must be injected.